Omar keeps rewriting a prompt that tells his cheap model to "ask for help when the case is hard," and the model keeps judging hard cases as easy. His setup is the Claude API advisor tool (beta flag `advisor-tool-2026-03-01`), where a cheaper driver model does the legwork and consults a more capable advisor such as Opus.

The pattern works best when a cheap signal gates the consult. Asking the driver to spot hard cases itself demands the very judgment it is missing. For an insurance claims agent, the Claude Cookbook cost optimization guide (August 9, 2026) names two such signals: a payout threshold and a fraud score band. In its eval, claims that reached the Opus advisor came back correct, and the errors were borderline escalations the driver handled alone. Omar picks a number already present in his case data and uses it to gate the consult.